`role_type` is the value that identifies a role in Zoom Cobrowse. According to the cobrowse-sdk skill in the partner-built Zoom plugin, part of Anthropic's knowledge-work-plugins repository on GitHub, Cobrowse uses two roles. A `role_type` of 1 denotes the customer session, and a `role_type` of 2 denotes the agent session:

- `role_type=1`: customer session
- `role_type=2`: agent session

The skill describes this arrangement in a concept guide titled "Two Roles Pattern".